Priya, a product designer, keeps a messy note on her laptop with half-formed questions, links she means to read, and promises she made in meetings. None of it fits in the design team's Slack channel, where it would only add noise.

Claude Tag, which she works with in Slack by mentioning `@Claude`, can take this on in a channel of her own. She creates a Slack channel that contains only her and Claude. That channel works the same way as any other channel with Claude in it. It suits work that doesn't belong in any specific team's channel: half-formed questions, personal digests, and the things she said she'd do. She pastes a request as a Slack message, Claude works with the channel's history and connections, and the result lands in that thread.